**Two arms of my Claude comparison came back with nearly identical numbers. Before I conclude that the models are equivalent, what should I check?**

Find out which model actually served each arm. If your results table takes its model id from the configuration file, it records what you intended to run, and that isn't proof of what answered. When you compare Claude configurations in an eval, record the model id from the API response and verify it for every arm before believing that arm's result. An arm here means one configuration under test, such as a particular model and effort setting. Once the ids in the responses confirm two different serving models, the tie becomes a result you can interpret. Until then, neither arm's score or cost tells you anything about the models you named.